**Behavioral instructions for file-read activation of Agent Skills**

The file-read version of the Agent Skills behavioral instructions, the short text placed beside the skill catalog, is for agents whose model activates skills by reading files. It directs the model to load the listed `SKILL.md` with its file-read tool on a description match, to resolve relative paths against the skill's directory, and to pass absolute paths to tools:

```
The following skills provide specialized instructions for specific tasks.
When a task matches a skill's description, use your file-read tool to load
the SKILL.md at the listed location before proceeding.
When a skill references relative paths, resolve them against the skill's
directory (the parent of SKILL.md) and use absolute paths in tool calls.
```